**Are secrets redacted from local session transcripts?**

*I figured that the Claude Compliance API scrubs passwords and tokens before returning a Claude Code transcript. Can I count on that?*

You can't. No masking is applied to URLs, credentials, or personal data, so handle every transcript as sensitive material.

The local session messages endpoint (`/v1/compliance/apps/sessions/local/{session_id}/messages`, available to Claude Enterprise organizations) rebuilds the transcript from the Claude API calls captured during the session. It returns user prompts, assistant text, tool calls, and the text portions of tool results. Apart from size truncation, that content arrives just as it was sent. A credential that a user typed into a prompt, or that appeared in the text output of a tool, is therefore returned unmasked.